**Choosing who does the delegated work**

A data engineer named Mei wrote a Claude Code skill that checks migration scripts and set `context: fork` so that it runs in an isolated subagent. Her team has already built its own database reviewer, saved in `.claude/agents/` as `db-reviewer`, and she wants that reviewer doing the checking.

The `agent` frontmatter field names the subagent configuration to use. It accepts one of the built-in agents (`Explore`, `Plan` or `general-purpose`) or any custom subagent from `.claude/agents/`. When the field is left out, Claude Code uses `general-purpose`, which is what Mei's skill had been running on.

```yaml
---
name: check-migrations
description: Review pending migration scripts
context: fork
agent: db-reviewer
---
```

The choice matters because the agent determines the model, tools and permissions under which the skill's task runs.